A plant worker who tells Claude "a machine went down" or "diagnose this and get it into the report" is asking for a diagnosis that ends up in the morning production report. Someone who already knows the workflow might say "run the breakdown chain" or "breakdown to next report" instead. In Anthropic's Claude for Manufacturing plugin, all four requests are named as triggers for one skill, `breakdown-to-next-report`, which chains `breakdown-diagnosis` into `daily-production-report`.